**Six kinds of tool, six placeholders**

Six kinds of tool can be connected: an office suite, a project tracker, a knowledge base, a calendar, email and chat. Plugin files refer to each through a placeholder made of two tildes and the category name, standing in for the user's actual tool:

```
~~office suite
~~project tracker
~~knowledge base
~~calendar
~~email
~~chat
```

These are the connector categories listed in CONNECTORS.md for the productivity plugin, which Anthropic publishes in its knowledge-work-plugins GitHub repository.